**What does the Leadfeeder plugin actually let me do inside Claude?**

The Leadfeeder plugin, listed on the Claude marketplace, is built to turn the companies visiting your website into sales pipeline without leaving Claude. Its listing names five kinds of work you can ask Claude to do with it: identify high-intent accounts, research buyers, find the right contacts, personalise outreach, and add companies to your lists. The starting point is visitor signal, meaning information about which companies have been on your site. From there the plugin supports each step up to a company being saved to one of your Leadfeeder lists, all within the same Claude conversation.